Ten million input tokens and two million output tokens cost $100 at base rates of $5 and $25 per million tokens. The same token counts cost $80 at base rates of $4 and $20. The more expensive pair of rates belongs to the older model, the legacy Claude Opus 4.8. The cheaper pair belongs to Claude Opus 5.6, which is the current Opus model and the one Anthropic suggests developers consider migrating to.